After acquiring a competitor, a moving company inherits a crew-scheduling server whose address isn't in the private ranges that the rest of its network uses. An engineer drafts an allow list containing only that server's range, expecting it to be added on top of what the proxy already permits.

The proxy in a Claude Enterprise MCP (Model Context Protocol) tunnel has a set of allowed address ranges, by default the RFC 1918 private ranges. The setting `upstream.allowed_ips` changes them, and its list replaces the default. A list with the single new range would leave out the company's existing servers, because all routes share the proxy settings.

The corrected list holds the narrowest range that covers the scheduling server, plus the ranges that the other servers use. It goes under `gateway.config` in chart values, or in `config/mcp-proxy.yaml` on Docker Compose.